The servers at a factory site have unreliable internet access. Ravi, the administrator, doesn't want Claude to start work on one of them when it can't download the company's central settings.

His engineers use Claude Desktop SSH sessions, which run Claude Code on a remote machine. To refuse a session when Claude Code can't fetch the organization's server-managed settings, Ravi adds this to each remote machine's managed settings, in its Claude Code MDM (mobile device management) policy if it has one, or else its managed settings file:

```json
{
  "forceRemoteSettingsRefresh": true
}
```

Order matters where a machine needs a proxy. He sets the proxy up for Claude Code first, or no session can start there. The key also applies to Claude Code run in a terminal on that machine. Sessions on another provider don't fetch his settings and need `allowedProviders` set to `["anthropic"]`, and sessions using credentials that don't fetch the settings can still start.